In the Claude for Manufacturing plugin, the `breakdown-diagnosis` skill ranks candidate causes for a machine failure and attaches four things to each one. The first is the evidence that supports the candidate. The second is a citation of the specific prior work orders behind it. The third is the expected fix, and the fourth is the cheapest discriminating test, meaning the cheapest test that would tell the candidates apart.